If outside guests are on a Google Meet call that Claude has joined, participants should not expect Claude to respond in the call chat. Note-taking continues on those calls, while chat replies do not happen. This is how Anthropic's Claude Meetings feature, which entered beta on Team and Enterprise plans with an announcement dated November 12, 2026, handles meetings with guests.